Of the three machines behind a locksmith dispatch service's Claude Enterprise MCP tunnel, only the newest has a bad identifier. The first one is correct, yet the developer is about to delete files there and rerun the installer.

That work is skipped. On Docker Compose with a server certificate that the setup component issues, a wrong domain or ID on only an added host calls for neither removing the stored domain nor running setup. The fix is limited to that host:

1. Correct its `.env` (`TUNNEL_DOMAIN` or `TUNNEL_ID`).
2. For a new ID, store a connect token there, in `data/connect-token`.
3. Copy the first host's certificate to that host only.

The copy is the step that applies the change. If the tunnel is a research preview one, it must be on release 3.0.0 or later.